### OAuth checks under `MCP_SDK_GENERATION=v1`

`MCP_SDK_GENERATION=v1` puts Claude Code v2.1.323 or later into compatibility mode, which relaxes two OAuth checks for Model Context Protocol (MCP) servers. First, a sign-in continues when the authorization response names an unexpected issuer, or names none although the server's metadata promises one. Second, token requests can go to an `http://` token endpoint that isn't at `localhost`, `*.localhost`, `127.0.0.1`, or `::1`. As a result, a sign-in can complete during an authorization server mix-up attack, and credentials can cross the network unencrypted. Remove the variable when your servers work without it.